**I'm new to this. While Claude Sonnet 5.6 is thinking, can I show users a little status line about what it's doing instead of a blank spinner?**

Yes, with thinking titles. Set the thinking display option to `display: "titles"`, and Claude Sonnet 5.6 can stream short titles describing what it's working on. Your interface can use those to show progress.

Know two conditions before you build on it. First, titles replace the thinking summary, so you get them in place of the summary you would request with `display: "summarized"`. Second, thinking titles are a beta feature of the Claude API, available on Claude 4 and later models.